**Who coordinates dates, freezes and SDK readiness for an MCP release**

A Model Context Protocol (MCP) release needs a calendar, a schedule for reviewing Specification Enhancement Proposals (SEPs), a soft freeze and a hard freeze, SDKs that are ready, publication and communications. Coordinating all of these falls to the primary release manager. Help with keeping up the SEP review queue and the handoff notes comes from a second person, who is also getting ready to lead the cycle that follows. MCP calls that second role the secondary release manager.